Claude Fable built a reusable Salesforce skill at Impel, the automotive AI company, after Chief of Staff Benjy Kest pointed it at Salesforce to map every object, field and relationship. The skill is a reference that lighter models can draw on. Kest, who named Fable 5.1 among Impel's frontier models, said in Anthropic's case study that he now uses Sonnet for quick one-off Salesforce questions. He said Sonnet references the skill Fable made and "performs almost five times better, and the reliability is almost 100% at this point."